**Q: We're moving our Managed Agents setup to Claude Models on Google Cloud (Anthropic managed). Can I keep running `ant beta:worker` there?**

No, the `ant` CLI's `beta:worker` command isn't supported on this platform, the Claude API that Anthropic operates and bills through Google Cloud Marketplace.

Managed Agents itself does work here, through the beta Google Cloud SDK clients such as `AnthropicGoogleCloud` in Python, with calls like `client.beta.sessions.*`. The difference concerns self-hosted workers: on this platform you write them yourself, and the steps for environment keys and the pre-built workers don't apply. Plan for one more thing in the move, since Managed Agents resources stay in your old Anthropic organization and setup creates a new one.